# Sizing the environment work for the `anthropic` Python SDK 1.x: four questions for a tech lead

Before scheduling a move from 0.x, a lead can bound the environment side of the job by answering four questions.

**1. Does anything still run on Python 3.9?** Version 1.x requires Python 3.10+. Search for `requires-python = ">=3.9"`, a 3.9 trove classifier, a `3.9` entry in the CI matrix, tox or nox environments, and a `python:3.9` base image. A hit means that raising the floor is a decision to make first. There is no emergency in it, because `pip` on 3.9 keeps selecting the last 0.x release and nothing breaks until the project moves.

**2. Which Pydantic major version is installed?** The answer does not affect the estimate. Both v1 and v2 remain supported.

**3. Who imports an HTTP library directly?** SDK 1.x is built on `httpx2`, the maintained fork of `httpx`. It arrives as a transitive dependency of `anthropic`, yet a project whose own modules import `httpx2` should list it among its declared dependencies. The `httpx` entry survives only when code unrelated to the SDK still relies on it.

**4. Which tool owns the lockfile?** After the `anthropic` requirement is bumped, that same tool regenerates the lock: `uv lock`, `poetry lock`, `pip-compile` or `pipenv lock`. The extras add no work, since `anthropic[bedrock]`, `anthropic[vertex]` and `anthropic[aiohttp]` are unchanged.

The full list of environment edits is therefore short: the Python floor, the dependency entries for `anthropic`, `httpx-aiohttp`, `httpx2` and `httpx`, and the lockfile. Edits to source code, such as switching SDK-bound HTTP objects to `httpx2`, are estimated separately.